Two engineers at a fantasy football site disagree over lunch. Their match summaries already come back from Claude as schema-checked JSON, and they know how that data is handled. Now they are adding schema-enforced arguments to a `swap_player` function, and one of them expects a different set of storage terms to learn.

The terms are shared. The JSON summaries use structured outputs, and the function uses strict tool use (`strict: true` on tools). Both run on one grammar pipeline, so the zero data retention terms for structured outputs also cover strict tools. Eligibility is qualified, and restrictions apply to Covered Models. Prompts and Claude's outputs are not stored. Only the JSON schema is cached, for up to 24 hours since last use, and for `swap_player` that schema is the tool's `input_schema`.